Two services at a film festival read details about the same uploaded program booklets, and their raw responses differ. The newer one is plain Go SDK code. The older one still adds a header copied from an early integration, and for booklets uploaded without a time limit it receives no expiry value at all.

That header is `files-api-2025-04-14`, from the beta period of the Claude API's Files API. Requests that send it get a file's expiry time back only when an expiry was set. Code that works with `ExpiresAt`, the metadata field for that time, should drop the header and use `client.Files`, available in Claude API Go SDK 1.65.0 or later now that the feature is out of beta. On that path, a file with no expiry has `ExpiresAt` equal to the zero `time.Time`, which gives the older service a definite case to check.